The client-side MCP helpers are conversion functions. They map Model Context Protocol (MCP) types to Claude API types for developers who manage their own MCP client connection, so no manual conversion code has to be written. The helpers come from Anthropic's SDK and work alongside an MCP SDK for the same language, which means both SDKs must be installed. In TypeScript, that second library is the TypeScript MCP SDK, and one command adds the pair:

```bash
npm install @anthropic-ai/sdk @modelcontextprotocol/sdk
```